A product designer wants a reusable critique template that compares new work against a reference mockup. Describing the mockup in words ("blue header, two columns") keeps losing detail. The Model Context Protocol (MCP), version 2026-07-28, lets a server place the picture itself in a prompt, its name for a message template, through image content.

Image content is meant for multi-modal interactions in which visual context is important. It sits in a prompt message's `content` field and looks like this:

```json
{
  "type": "image",
  "data": "base64-encoded-image-data",
  "mimeType": "image/png"
}
```

Two requirements apply. The image data MUST be base64-encoded, and it MUST come with a valid MIME type, the label that identifies the file format. The developer helping her therefore encodes the PNG mockup as base64, puts the result in `data`, and sets `mimeType` to `image/png`.